# For and against: starting every coding task at `low` effort

**Proposal.** A Claude Opus 5.5 coding agent currently runs all tasks at `high` effort. The change would run each task at `low` first and repeat only the failures at `high`.

**For.** Anthropic computed this policy task by task on a SWE-bench Pro subset with Claude Opus 5.5. A fixed `high` solved 95.3% at $0.29 USD per task. Starting at `low`, 13% of tasks failed the first pass, and after their re-runs about 97% were solved for about $0.17 USD per task. Starting at `medium` reached about 97% for about $0.24 USD. Both re-run figures include the failed cheap attempts. Lower effort usually generates fewer tokens, and generated tokens are the expensive kind: on Claude Opus 5.5, as on Claude Haiku 5.5, Claude Sonnet 5.5, Claude Fable 5.2 and Claude Fable 5.1, output costs five times input, and an agent loop resends it as input on each later turn.

**Against.** The policy needs a failure signal, which in the measurement was the benchmark's own tests. Where the checker accepts bad work, those failures go through without a re-run. Every task that fails the first pass also takes two runs' worth of wall-clock time.

**An argument to drop.** The rise from 95.3% to about 97% is not a reason to adopt the change. Most of it comes from getting a second attempt; re-running a `high` run's failures at `high` scores about the same and costs more.

**Verdict.** Adopt it for the saving if outcomes are checkable, the checker is trustworthy and slower failures are acceptable.